The same profile can lose or win against an exported key depending on how it is selected. Named through the `ANTHROPIC_PROFILE` environment variable, a profile (a named configuration file) follows the Anthropic SDK's credential order, where `ANTHROPIC_API_KEY` and `ANTHROPIC_AUTH_TOKEN` rank higher. Named on the `ant` command line, it steps outside that order. In the latest version of `ant`, API requests made with such a profile disregard those two variables and `ANTHROPIC_BASE_URL` as well. The command-line option with this behavior is `--profile`.